**`allowedEgressHosts` and the built-in browser**

`allowedEgressHosts`, the Claude Desktop on 3P (third-party deployments) key that lists the hosts chats, tasks and Code's sandbox may reach, also limits the built-in browser in two cases. The first is an empty list. The second is a list that holds any plain entry other than `*`, for example one for `*.corp.com`:

```json
[{"host": "*.corp.com"}]
```